The Claude directory is Anthropic's listing of connectors, the links that give Claude access to outside apps on a user's behalf. It launched in July 2025. In an announcement on April 23, 2026, Anthropic said the directory had grown to over 200 connectors since that launch, spanning popular apps for design, finance, productivity and health.